When a Zoom Meeting SDK integration on macOS breaks, there are four documented areas to consider. The auth or signature may be mismatched, or the mismatch may lie in the join/start parameters. In custom UI mode, the trouble may be the ordering of delegates and controllers. A permission or role may also be mismatched at the level of a feature. The Zoom plugin for Claude, in the `anthropics/knowledge-work-plugins` GitHub repository, calls these four areas failure domains in its macOS Lifecycle Workflow reference.